**Troubleshooting: an attestation never reached the SIEM**

*Symptom.* Your integration ingests the Activity Feed of Anthropic's Compliance API (`GET /v1/compliance/activities`). Someone attested to a security control, meaning they recorded a statement about a recommended setting or practice. No `org_security_control_attestation_updated` event shows up in your security information and event management (SIEM) system. The organization has Security posture activities, and other activity types arrive normally.

*Cause 1: a filter excludes the type.* Inspect the request for `activity_types[]`. An unfiltered read of the whole feed already includes Security posture activities. A filter that lists only other types leaves them out.

*Cause 2: the handler rejects what it does not know.* Look for code that discards or fails on an unfamiliar `type` or field value. The handler should pass such activities through, including Security posture activities with a value it has not met before.

*Cause 3: the reader only asks for newer activities.* See whether each run resumes from a saved cursor or from a `created_at.gte` that advances every time. A Security posture activity can become queryable late, with a `created_at` behind the point the reader has reached, and such a reader skips it permanently. This happens even with no filter at all. Add a re-read of the last 4 hours to every run and a re-read of the last 15 days once a day, dropping any `id` already stored.

*Confirming the fix.* Have a person attest to a control, then run the loop until that activity is stored. One further run should add no duplicate of it.